**Q: A colleague insists strict tools only arrived with the Claude 5 generation. Our service is pinned to `claude-opus-4-5-20251101`. Is he right?**

He's mistaken; your model is supported. Strict tool use, where `strict: true` on a tool definition makes inputs follow your JSON Schema, works on six Claude 4-series models:

- `claude-opus-4-8`
- `claude-opus-4-7`
- `claude-opus-4-6`
- `claude-opus-4-5-20251101`
- `claude-sonnet-4-6`
- `claude-haiku-4-5-20251001`

You can add `"strict": true` to your tool definitions without changing models. Anthropic has separate guidance on structured outputs for Claude 5.5 and earlier models, which includes these, so read it before shipping. The conformance guarantee applies when the stop reason is `tool_use`.